Connecting a Claude Code plugin to a hosted cloud service, such as the official Model Context Protocol (MCP) servers from Asana or GitHub, requires nothing to be installed locally. The OAuth flow runs automatically: a prompt appears on first use, and token management belongs to Claude Code. The configuration is a type and an address:

```json
{
  "hosted-service": {
    "type": "sse",
    "url": "https://mcp.example.com/sse"
  }
}
```

The plugin-dev mcp-integration skill names this server type SSE (Server-Sent Events) and rates it best for cloud services.